The skill-creator skill is a Claude skill that helps people write other skills. A skill is a set of custom instructions, kept in a SKILL.md file, that extends Claude's capabilities for a specific task or domain. While guiding a user toward a well-structured skill, skill-creator asks clarifying questions, suggests improvements to the description, and helps format the instructions properly. It can be found in the Skills repository on GitHub and directly via Claude.ai. Anthropic's guide "How to create Skills," dated November 19, 2025, calls it particularly valuable for a user's first few skills.